**Half our admins edit Claude Tag by clicking around in claude.ai, and the other half run scripts against the API. Do I have to pull two histories and merge them?**

One query to the Activity Feed is enough. A Claude Tag change produces the same Activity Feed events whichever route it took, the Claude Tag API (in beta, for Claude Enterprise organizations only) or claude.ai. An admin's click and a script's request for the same change show up under the same event names.

A few changes break that symmetry, and replacing a secret is one of them, so don't assume identical events there. The feed also records changes only while the Compliance API is on for your organization.